Some files on the Claude API's beta Files API stop being available for download at a fixed moment, while others never expire. When a file was uploaded with `expires_in_seconds`, that moment is its upload time with the given value added. The metadata reports the moment as an RFC 3339 datetime string, and reports null for a file with no expiry. In results from `GET /v1/files` (List Files), the optional field to read is `expires_at`.